The on-call technician at a school district comes in to find a long list of warnings from overnight. Many look alike, and clearing them one at a time would take up her morning.

Her district monitors its devices with LogMeIn Resolve, a remote monitoring and management (RMM) platform, and the Resolve connector for Claude lists cutting alert noise among its uses. According to the marketplace listing, a technician can review which alerts are firing, spot the pattern, and acknowledge them in bulk. The connector's tools include one named `acknowledge_alerts`. She can ask Claude in plain language what is firing, look for what the alerts have in common, and then acknowledge the group together. The listing says read actions never change data, while creates, updates and session actions are hers to approve.